A school's IT coordinator, Mr. Adeyemi, tested a class-schedule MCP server with Claude Code at `http://localhost:8000/mcp`, and it connected. He tried the same address in the Claude app on that very laptop, and it didn't work.

The Claude app connects to remote MCP servers from Anthropic's cloud, not from your computer, so it can't reach localhost. The server needs a public HTTPS URL. Unlike Claude Code, the Claude app also connects only on the standard HTTPS port, so the URL leaves out the port number. The path stays. Once the server is hosted at the hostname `classes.example.com` with its path unchanged, the URL to enter is:

```plaintext
https://classes.example.com/mcp
```

He should add sign-in before hosting unless all the server's tools are safe for anyone to use.